The freee plugin for Claude supplies reference material for operating the freee API via MCP. Its marketplace listing names API references and task recipes in the English description. The Japanese description adds that the plugin provides detailed API references along with a guide to making API calls using freee-mcp, the MCP tool that the plugin's skill works with.